**Six APIs for managing Zoom Events VOD channels**

Six Zoom Events APIs manage on-demand video (VOD) channels. Three handle the channel itself (Create VOD channel, Update VOD channel, Delete VOD Channel), two handle its videos (Add VOD channel videos, Delete VOD channel video), and the last is VOD channel actions. The classic OAuth scopes reference in the partner-built Zoom plugin for Claude associates the full set with `zoom_events_vod_channels:write` and with `zoom_events_vod_channels:write:admin`.